**Review comments on a pull request: "Bump agent to Claude Opus 5.6"**

The pull request updates an agent in Claude Managed Agents (beta) with the Python SDK. `agent` is the retrieved agent, which has an effort level, fast mode and an inference geo pin of `"us"`.

```python
updated_agent = client.beta.agents.update(
    agent.id,
    version=agent.version,
    model={"id": "claude-opus-5-6"},
)
```

**Right field.** Changing `model` on the agent definition is how you move to a new model. Expect the change on the next session that you create; certain cases keep the old model.

**Blocking: three settings reset.** The `model` field holds more than the ID. An update to a new model replaces the entire value, so every setting left out is reset. The retrieved agent shows the current settings, so send the ones we want to keep.

- `inference_geo` pins where inference runs. As written, the agent loses its pin. If the agent listed other agents with the same pin, the API would return a 400 error instead. Send the pin.
- `effort` sets the model's effort level. Omitted, it takes a default level for the new model, provided that model takes an effort level. That default might differ from the model's Messages API default. Choose the level again, starting from the new model's recommended level.
- `speed` becomes `"standard"` when omitted. `"fast"` runs the model in fast mode at premium prices. Please confirm whether leaving fast mode is intended.

**Suggested change**, with `"medium"` standing in for the effort level we choose:

```python
updated_agent = client.beta.agents.update(
    agent.id,
    version=agent.version,
    model={
        "id": "claude-opus-5-6",
        "effort": "medium",
        "inference_geo": "us",
    },
)

print(updated_agent.model)
```

To keep fast mode on a model that supports it, also set `speed` to `"fast"` in the object.